Elena, an evening student with a day job, already has her course details written down in a document and dreads typing them out again from memory for a setup interview. The cold-start-interview skill in the law-student plugin, part of Anthropic's claude-for-legal repository, is written to spare her that. It tells Claude to assume the answer exists somewhere. When a question asks for information that is probably written down already, Claude is to prompt for a link or a paste before asking her to type it from memory.

For anything longer than a sentence, the default ask is: "Paste a link or a doc, or give me the short version." Elena can paste her document, or summarize briefly if that is easier. The skill's reasoning is that an interviewer who makes people re-type what they have already written has failed the first job of an interviewer.